A wealth manager has five subjects in mind for a household's quarterly review and wants vetted material on them, but he isn't sure how many will be looked up or where the results will land.

In the `/pre-meeting` skill of Anthropic's Claude for Financial Advisors plugin, source 9 is the research platform (for example Capital Group). A subagent named `research-read` reads it for up to three topics, and each dispatch carries the topic alone, with no client data. Its entries are placed first in the prep document's Talking Points, as returned. Topics past those three are named in the close as research Claude can add, provided a research platform is connected. If there is no topic, or no connector, the prep document says nothing about the research platform. A finding never fills a missing client fact and never becomes a recommendation.